# Why the Agent Proxy egress check runs twice

Claude Code's self-hosted Agent Proxy (public beta) sits between self-hosted runners and the hosts their sessions call. The runner egress rule limits what a runner can reach. The test for that rule is a Bash script, `egress-check.sh`, which checks that the proxy answers and that other paths, such as DNS, outside hosts and cloud metadata, are blocked. Each probe prints one line through helpers like these:

```bash
result() { echo "$1 $2"; [ "$1" = PASS ] || status=1; }
blocked() {
  if timeout 5 bash -c 'exec 3<>"/dev/tcp/$0/$1"' "$2" "$3" 2>/dev/null
  then result FAIL "$1 connects"; else result PASS "$1 is blocked"; fi
}
```

Any failed connection is reported as `is blocked`, including one aimed at a wrong address. The script is run twice: first as a control run outside the egress rule, and then under the rule, on a throwaway VM or in a new pod.

Getting outside the rule depends on the platform. On a throwaway Linux VM, run the script as root, because the egress rule lets root through. In Kubernetes, use a pod in another namespace that has default DNS settings and no egress policy. Leave the init container off that pod, set its `net.ipv4.ping_group_range` sysctl to `0 2147483647`, and run the script with `kubectl exec` once the pod is running.

The control run is read in reverse. Lines that end in `connects` or `answers` print `FAIL`, and that is the expected result outside the rule. A line that ends in `is blocked` is the one needing attention: correct the address it probes, or ignore the line if your network lacks that path.